The waitlist at a consumer protection clinic is long, and its director is deciding whether software could sort new clients into yes and no piles. He looks at the client-intake skill in the legal-clinic plugin, part of Anthropic's claude-for-legal repository.

That skill will not make the call. Deciding case acceptance is listed among the things it does not do, with the roles stated as "Student analyzes, professor decides." Claude's job under the skill is to speed up gathering and structuring information, while the lawyering stays with people.

What the director would get from `/legal-clinic:client-intake` is a formatted case summary with a triage classification: Urgent, Time-sensitive, Standard, or May be out of scope. That label is an input for triage and is not an acceptance decision. The student analyzes the case from the summary, and the supervising professor decides whether the law school clinic takes it.